Tracing an inherited value back to its origin can end in claude.ai rather than in the Claude Tag API, the beta for Claude Enterprise organizations. Take a Slack channel kept under an Enterprise Grid's ID: one of its settings names a `slack_workspace` as its source, but a Get Slack Workspace request for that ID answers `404`. The value was saved by an owner on the Grid itself, and the channel inherited it from there. These are settings stored on a Grid, and claude.ai is the place to view them.